A founder is setting up her small company's books, and parts of the eight-step roadmap in front of her do not fit. Her wallets see little activity, and she has no use for named contacts yet.

The `tres-onboarding` skill in the TRES Finance plugin for Claude Code lets the user skip any step that is not relevant. Its examples include:

- An entity with no EVM wallets can skip Step 3, balance validation.
- A user with no need for contacts right now can skip Steps 6-7, which export unidentified addresses and import the labeled contacts.
- An entity with no high-volume wallets can skip Step 8, rollup rules.

She can therefore skip Steps 6-7 and Step 8. The skill tells Claude to always respect the user's choice and move to the next step.